Anthropic's "Building effective human-agent teams" (June 24, 2026) offers five questions for people laying the foundation for a team of humans and AI agents. Is all the information and access that agents and humans need both public and broadly searchable? Can the roster of humans and agents be written down, along with what each member owns? Does every human and agent have the right tools for the job? Are there rubrics or tests to verify key work products? Does the team have a clear north star, meaning an ambitious guiding goal, that everyone can reference?